**I get asked about keystrokes, yet Claude just dragged a window with no prompt. Bug?**

That's expected if your `confirm` asks only about tools in an `ASK_FIRST` set and that set is `KEYBOARD`. In the computer toolset (beta, Python and TypeScript Claude SDKs), this pattern approves unlisted tools, so clicks and drags run without asking. Add the eight click tools:

```python
KEYBOARD = {"type", "key", "hold_key"}
CLICKS = {
    "left_click", "right_click", "middle_click", "double_click",
    "triple_click", "left_click_drag", "left_mouse_down", "left_mouse_up",
}
ASK_FIRST = KEYBOARD | CLICKS

def confirm(context: BetaComputerConfirmContext) -> bool:
    if context.member not in ASK_FIRST:
        return True
    return ask_user(f'Allow the "{context.member}" tool?')
```

`ask_user()` is your own function, and the context type comes from `anthropic.tools.computer`. In TypeScript, write `new Set([...KEYBOARD, ...CLICKS])`. Tools outside both groups are still approved automatically.